An internal finance dashboard at a logistics company shows what each employee may spend on Claude per month. Every row includes an ID starting with `spl_`, and the developer wants a click on it to open the rule behind that cap.

The Spend Limits API, available only to Claude Enterprise organizations, has a lookup for this. `GET /v1/organizations/spend_limits/{spend_limit_id}` returns one configured spend limit, so it can show the row that a `spend_limit_id` field pointed to. The call needs an Enterprise Admin API key with the `read:spend_limits` scope. In the Python SDK:

```python
client = anthropic.Anthropic()

spend_limit = client.beta.organization.spend_limits.retrieve(
    "spl_01AbCdEfGhIjKlMnOpQrSt"
)
print(spend_limit.id, spend_limit.amount or "none")
```

On a configured row, a `null` amount means only that no numeric limit is set. The member's row from `GET /v1/organizations/spend_limits/effective` distinguishes unlimited from included-usage-only.